The handover notes for a brewery's batch-tracking agent have three blanks: which address the server answers on, where its data lives, and what its logs look like. The developer never set any of these on the team's self-hosted Claude Managed Agents server, so the defaults fill them in.

Left unset, `server.addr` is `127.0.0.1:8400`. `store.backend` is `memory`, and a restart erases everything kept there; the other value is `postgres`. Logs come out as `text` (`logging.format`) at `info` level (`logging.level`). Written out in the YAML settings file, those defaults read:

```yaml
server:
  addr: 127.0.0.1:8400
store:
  backend: memory
logging:
  format: text
  level: info
```

The startup log helps confirm what is really in effect. It lists the settings that were set and most defaults, each with the origin of its value, such as `server.addr=0.0.0.0:8400 (file)`.